Nightly evaluation runs at a wine-list translation startup began failing once someone repointed them at the Google Cloud project built for restaurant-group clients. The client traffic in that project works fine.

That project has Enterprise Frontier Safeguards (EFS) on, a beta feature (Preview on Google Cloud) for Claude Models on Google Cloud (Google managed). Each client request carries a user profile ID in the `anthropic-user-profile-id` header. On the models that EFS covers, the project refuses any request without an active profile, and the startup's internal evaluations have none.

The fix is to move them. A platform sends its own traffic through another Google Cloud project, and it does the same for end customers who don't have EFS. The EFS project is reserved for end customers with EFS, each identified by an active profile on every request.